**Does the sample client cover your case?**

Before reusing sample code, ask three questions about your setup. Could the agent call `deploy` more than once? Is a budget involved? Might some other call end up waiting on you? A yes to any of them puts you beyond the sample's scope, because it expects a single `deploy` call, no budget and no further waiting call. These are the stated limits of the Python tutorial client for async tools, the Claude Managed Agents beta feature (header `managed-agents-2026-04-01`) for messaging an agent while a custom tool runs.